**Q: Before I ask my lab manager for budget: how much is a ToolUniverse license for use with Claude? I assume the advanced tools sit behind a paid tier.**

There is no paid ToolUniverse tier to budget for. ToolUniverse, the scientific tool ecosystem that connects to Claude as a desktop extension in the Claude Desktop App, is open source under the Apache License 2.0, and that license allows free access to every feature in it. The source code is published on GitHub. One caveat applies to the data: ToolUniverse is an integration platform for third-party scientific databases and services, and the rights to that content stay with the original owners. ToolUniverse takes no responsibility for the accuracy, completeness or continued availability of those external resources.